**Turning unvisualized data into decisions**

Much of the health facility data available to the International Rescue Committee (IRC) comes in paper and digital formats that differ between countries and even between sites in one region. The offline dashboards the IRC built with Claude will let it "turn data we already had but couldn't visualize into something we can actually use to make the decisions that we want to make," in the words of the person who called this one of the most exciting parts of the work. That person is Kristy Crabtree, the IRC's global lead of technology for programs, quoted in Anthropic's customer story.